`/statusline` generates a custom status line for Claude Code, using your `.bashrc` or `.zshrc` as the basis. The line can display the model, the directory, the remaining context, the cost, or anything else you want to keep in view. It is one of several Claude Code commands for customizing the environment, alongside `/color` and `/keybindings`.